Between 1,500 and 5,000 highly variable genes is the range in which scvi-tools is said to work best. A value of 2,000, set with `n_top_genes=2000`, falls inside it, and the selected genes are kept with `adata = adata[:, adata.var['highly_variable']].copy()` on the AnnData object. Both the range and the worked examples at 2,000 genes come from the data preparation reference of the scvi-tools skill in Anthropic's Bio-Research plugin.